**Scope of the `worktree` setting in Claude Code**

The `worktree` setting, which configures the git worktrees that Claude Code creates, is accepted in all four settings files: user settings at `~/.claude/settings.json`, project settings at `.claude/settings.json`, local settings at `.claude/settings.local.json`, and the managed settings an organization deploys. The one exception is the sub-key `worktree.location`. It has user scope only and belongs in `~/.claude/settings.json` on the remote machine that Claude Desktop SSH sessions connect to.